The `--generate` mode of the flashcards skill in Anthropic's law-student plugin creates new cards. It takes a subject, given as a class name or topic; a source, which can be an outline path, notes, or the existing outline recorded in the plugin's CLAUDE.md file; and an optional card count target, which defaults to 10-20 cards per session. The resulting cards are written here:

```
~/.claude/plugins/config/claude-for-legal/law-student/flashcards/[subject]/cards.md
```